The Claude Pro free trial offer on the page for Anthropic's webinar "Best Practices: Claude for Excel and Claude for PowerPoint" included terms for people in the EU/EEA. They had the right to withdraw from the contract within 14 days of subscribing without giving any reason. By starting the free trial and accessing Claude Pro, however, they consented to immediate performance of the service. They also acknowledged that they would lose the right of withdrawal once they had fully accessed the digital content during the withdrawal period.